When a transaction lands in the wrong period judged by its delivery or service date, the mistake is a cut-off error. Posting to a period that is incorrect or already closed carries a separate label, wrong period. Recording one transaction twice creates a duplicate entry, and the check for that should happen before posting. Anthropic's finance plugin draws these distinctions in the common errors list of its `journal-entry-prep` skill.